Mostly mechanical edits, with nothing new to learn about how calls are structured: that is what a Python team should expect when its Claude API client leaves the last 0.x release. The methods were not restructured, so the effort goes into items like removed deprecated surface and the changed HTTP library. This small step was a deliberate design choice for version 1.x of the `anthropic` SDK.